**Running self-hosted Claude Managed Agents on Kubernetes. Should I mount a volume for the server's log directory?**

There is no log directory to mount. The self-hosted Claude Managed Agents server writes its log to standard error and keeps no log files of its own. On Kubernetes, the platform collects the log from standard error, and Docker or a service manager does the same when you run the server under one of those.

Retention follows from that arrangement: how long log lines last is decided by your log pipeline and not by the server. If you want the log kept longer or dropped sooner, make the change in whatever system receives it from standard error.